# Requirements for an internal plugin review dashboard

This specification covers a dashboard that displays plugin versions read from the Plugins API (Claude Enterprise organizations only; `GET` endpoints accept the `read:plugins` scope). It shows `reach`, a one-value summary of how far a version extends, and `content_scan`, the content scan result.

**R1. Give `null` reach its own label.** Display "unclassified" and never group it with `contained`. It can come from a version stored before components were recorded, or from an unreadable `SKILL.md` or command file. Today's rules never rate a version with such a file as `contained`.

**R2. Caption older versions.** `reach` is normally worked out at storage time under the rules then current, so an old value can be lower than the true reach.

**R3. Do not derive risk from `components`.** That list leaves out monitors (background commands that keep running during a session), LSP (Language Server Protocol) servers, workflows (scripts Claude Code can run) and app settings. A `monitors/monitors.json`, a root `.lsp.json` or a file in a root `workflows/` folder makes a non-`remote` version `privileged`. An empty list may sit beside `privileged` or `remote`.

**R4. Refresh scan results for served versions.** A failed scan that was allowed in claude.ai can be reported as `completed` with `warn`, and during that time the version can be served and can be set as the served version. If it stops being allowed, the newest completed scan's verdict is reported. A served version that then shows `fail` or `unknown` is withheld from members, which should raise an alert.

**R5. Offer no "allowed" indicator.** Responses have no such marker. Watching for changes cannot supply one either: allowing a version that already reads `warn` leaves `content_scan` untouched.